**Which activity tells me a doc was added to a Claude project, and what's on it?**

Use `claude_project_document_uploaded` (object name `ClaudeProjectDocumentUploaded`) in the Compliance API activity feed. It records that a document was uploaded to a Claude project.

```
GET /v1/compliance/activities?activity_types[]=claude_project_document_uploaded
```

Its required IDs are `claude_project_document_id`, the uploaded document (like "claude_proj_doc_01HX..."), and `claude_project_id`, the project it went into (like "claude_proj_01HX..."). Three optional fields add detail. `inference_hooks_not_checked_reason` explains why the document was stored with no verdict from the Inference hooks endpoint. `purview_sensitivity_labels` reports the Microsoft Purview sensitivity labels of the file the text was extracted from. `filename` is also optional. Any of the three can be absent or null.